The first run of a textile mill's "back to baseline" script finished cleanly across twelve company Claude extensions. A second run, started by mistake, failed on the very first one with a not-found error, although the extension is plainly still there.

The script calls `DELETE /v1/organizations/plugins/{plugin_id}/installation_settings/organization` in the Plugins API for Claude Enterprise (scope `write:plugins`). An installation setting says who can use an organization-owned plugin, and deleting one returns `404` when the target holds no setting of its own. After the first run, each plugin already inherits its marketplace's default, so the `organization` target has nothing left to remove. The same applies to a group's `rbac_group_` target that holds no setting.

The script can skip plugins whose `organization_installation_preference_inherited` is already `true`. Ignoring every `404` is less precise, because these endpoints also return `404` for a member-owned plugin.